Claude in Chrome, Anthropic's browser extension for Claude, was piloted with trusted partners so that Anthropic could collect real-world feedback on uses, shortcomings and safety issues. According to Anthropic's August 25, 2025 announcement, that feedback would let it build robust classifiers and teach future models to avoid undesirable behaviors. The company added that it could share what it learned with anyone building a browser-using agent on its API.